Every Sunday night, a job board wants Claude to tag the week's new postings by seniority. Answers are needed by Monday morning, so instant replies don't matter, but cost does.

The Message Batches API suits this: it charges 50% of standard prices, and most batches complete within 1 hour, with a 24-hour maximum. The Python SDK workflow has four steps. First, prepare a list of `Request` objects, each with a `custom_id` and `params`. Second, create the batch. Third, poll with pauses until `processing_status` is `"ended"`. Fourth, iterate the results.

```python
import time

batch = client.messages.batches.create(requests=requests)

while True:
    batch = client.messages.batches.retrieve(batch.id)
    if batch.processing_status == "ended":
        break
    time.sleep(10)

for result in client.messages.batches.results(batch.id):
    print(result.custom_id, result.result.type)
```

Results remain available for 29 days after creation.